Capitalization matters when attaching an environment to a new Claude Managed Agents session in PHP: the argument's last two letters are both uppercase, giving `environmentID`. The same minimal request, for SDK 1.0.0 or later, also enables async tools with a one-key array and labels the session with a string. Those use `asyncTools:` and `title:`, next to `agent:`, on `$client->beta->sessions->create()`.

```php
$session = $client->beta->sessions->create(
    agent: $agent->id,
    environmentID: $environment->id,
    asyncTools: ['type' => 'enabled'],
    title: 'README summary',
);
```